# The JSON a Claude Code hook receives

Hooks in Claude Code are handlers that run automatically at fixed points in a session, and each one is handed a JSON description of the event that triggered it. How the JSON travels depends on the handler: a command hook reads it from stdin, and an HTTP hook finds it in the body of a POST request.

The object has two layers. Common fields are shared across events, and event-specific fields are added on top. This is what a `PreToolUse` hook sees on stdin before a Bash command runs:

```json
{
  "session_id": "abc123",
  "prompt_id": "550e8400-e29b-41d4-a716-446655440000",
  "transcript_path": "/home/user/.claude/projects/.../transcript.jsonl",
  "cwd": "/home/user/my-project",
  "scratchpad_dir": "/tmp/claude-1000/.../scratchpad",
  "permission_mode": "default",
  "hook_event_name": "PreToolUse",
  "tool_name": "Bash",
  "tool_input": {
    "command": "npm test",
    "description": "Run test suite",
    "timeout": 120000,
    "run_in_background": false
  },
  "tool_use_id": "toolu_01ABC123..."
}
```

The last three keys, `tool_name`, `tool_input` and `tool_use_id`, are the event-specific layer. Everything above them is common. Among those, `session_id` identifies the current session, `cwd` is the working directory at the moment the hook is invoked, and `hook_event_name` names the event that fired.

Two common fields need more care. The UUID in `prompt_id` identifies the user prompt being processed, and it equals the `prompt.id` attribute on OpenTelemetry events, which lets you line up hook output with telemetry. Before the first user input, the field is absent.

The other is `transcript_path`, which points to the conversation JSON. That file can lag behind the session: when a hook fires, the newest messages of the current turn may not be in it yet. A hook that wants the final assistant text of a turn should take it from `last_assistant_message`, a field on the `Stop` and `SubagentStop` events.